Telling the Claude Messages API which JSON shape to answer in takes one addition to the request body. Alongside `model`, `max_tokens` and `messages`, add an object that nests the schema under a `schema` key and labels it with `"type": "json_schema"`:

```json
"output_config": {
  "format": {
    "type": "json_schema",
    "schema": {
      "type": "object",
      "properties": {"demo_requested": {"type": "boolean"}},
      "required": ["demo_requested"],
      "additionalProperties": false
    }
  }
}
```

That nested object is the structured outputs parameter, referred to as `output_config.format`.